Slow responses from an application that calls the Claude API have a published resource from Anthropic devoted to them. An engineer who wants to cut the time users spend waiting can open https://platform.claude.com/cookbook/latency-optimization-latency-optimization on the Claude Platform site. The page at that address is a cookbook, and its title is "Latency optimization on the Claude API".